Cloudflare is the transport provider for MCP tunnels on Claude Platform (research preview): it operates the underlying network, while Anthropic provisions and controls the tunnel. It cannot read request or response payloads. Those are protected by inner TLS, a handshake between Anthropic's back end and the proxy container in your network, and you alone hold the private key for the proxy's server certificate. Cloudflare's edge servers and the cloudflared connector pass along ciphertext only. Inside your network, payloads first become readable at the proxy.